**Q: Our team usually picks models off the standard benchmark tables. I assume Nomura Research Institute chose Claude the same way?**

No. According to Anthropic's case study, Nomura Research Institute (NRI) does not rely on standard industry benchmarks. When it builds an AI solution for a client, NRI evaluates multiple AI models to find the best fit for the specific task, and it does so with custom tests based on real Japanese business operations. The aim is to measure how a model performs in practical settings. That process led NRI to select Claude in Amazon Bedrock for its specialized terminology review system for Japanese business documentation. Claude 3.5 Sonnet achieved top performance in NRI's internal benchmarks.